Late in the evening, a lab technician has sent Claude a group of requests to summarize experiment notes, and he wants his script to keep checking whether the work is finished. In the Claude API's beta Message Batches API, a group of Message creation requests is called a Message Batch, and one batch is retrieved by its ID:

```
GET /v1/messages/batches/{message_batch_id}
```

This endpoint is idempotent, meaning that repeating the call has the same effect as making it once, and it can be used to poll for Message Batch completion. His script can therefore call it repeatedly. To get at the summaries themselves, he takes one more step: he makes a request to the `results_url` field in the response.